A Claude Code session saved in another worktree or another project may be missing from the session picker's default view, because sessions are stored per project directory. To see sessions from all worktrees of the repository, press `Ctrl+W` in the picker. For the broadest view, covering every project on the machine, the shortcut is `Ctrl+A`.